**Q: None of the quick fixes solved my nf-core problem. Who do I ask, and in what order?**

The troubleshooting reference of the nextflow-development skill, which is part of the bio-research plugin in Anthropic's knowledge-work-plugins repository, ends with three numbered steps for getting help. The first is to check `.nextflow.log` for error details. The second is to search the nf-core Slack, for which it gives the link https://nf-co.re/join. The third is to open an issue on GitHub at `https://github.com/nf-core/<pipeline>/issues`, where `<pipeline>` is replaced with the name of the nf-core pipeline you are running. In that sequence the log comes before any outside channel, and filing a GitHub issue is the last step.